Platform rules change without notice and the model's snapshot of them is almost always stale, according to the launch-review skill in the product-legal plugin of Anthropic's claude-for-legal repository. A platform policy therefore never gets the stable-reference tag `[settled]`, and a launch that hinges on one requires fetching the current policy page in-session. Google Play policies, Apple App Store Review Guidelines, card-network rules, ESRB / PEGI descriptors, app-store in-app-purchase policies and Meta / Snap / TikTok creator rules, when cited without the live page, are tagged `[platform policy — verify against live docs]`.